**`ant apply --dry-run agents environments` and its merge-time counterpart**

`ant apply --dry-run agents environments` is the pull request step of a CI pipeline for Claude Managed Agents files, using the Anthropic CLI 2.18.0 or later. Its counterpart with `--yes` runs only on a push to the default branch, where the merge serves as the approval, and `claude-lock.json` is committed afterwards. Both run from the directory holding `claude-lock.json`, normally the repo root, and name the project's resource directories in place of `.`.

```sh
ant apply --dry-run agents environments   # pull requests
ant apply --yes agents environments       # push to the default branch
```